`rate_limit_id` is the value passed when setting a workspace's rate-limit overrides for a rate-limit group in the Claude API. It takes the `id` of the organization rate-limit entry for that group, as returned by the beta List Organization Rate Limits endpoint, `GET /v1/organizations/rate_limits`. The entry's top-level `id` is the one to use; the group's own identifier, `group.id`, is a separate value.